**I figured Claude Managed Agents transcripts vanish once a run ends, and that self-hosting automatically means ZDR. Correct on both?**

Neither holds. Sessions in Managed Agents (beta) are stateful resources, and their transcripts persist until you delete them. Removing a transcript is an action you take; the end of a run doesn't do it for you.

As for zero data retention (ZDR), Managed Agents is not eligible, with a single exception: self-hosted Managed Agents under Legacy ZDR. Self-hosting alone isn't the condition, because the exception names both parts, self-hosted and Legacy ZDR. Outside that combination, treat Managed Agents as not ZDR-eligible.